**Q: I assumed the `QualityMonitor` sample in the Zoom plugin's Windows Meeting SDK guide only reports quality when my code asks for it. Is that right?**

No, that covers half of it. The `QualityMonitor` class in the Zoom plugin for Claude monitors in two ways. Its `CheckQuality()` method runs on demand: you call it, and it queries the meeting service for the local user's current connection quality. The class also overrides `onUserNetworkStatusChanged`, the real-time callback from `IMeetingServiceEvent`, which delivers quality updates for all users in the meeting and not just the local one. A single object therefore gives you a snapshot whenever you request one and reacts to updates as they arrive.